A CI job that manages a Claude Platform organization through the Admin API may need an access token with the `org:admin` scope, for example to reach the service-account endpoints. Logging in interactively with `ant auth login` is not the route for such a job. For CI and other non-interactive workloads, the token should be minted with Workload Identity Federation, abbreviated WIF.